`requiredMinimumVersion` and `requiredMaximumVersion` are keys in Claude Code managed settings, the policy an organization deploys to developer machines. Both fail open by design: when either holds an invalid value, Claude Code drops that value rather than enforcing it. This differs from managed keys that fail closed, such as `allowedMcpServers`, whose invalid value is enforced as an empty allowlist until fixed.